**I added a `WorktreeCreate` hook for our Mercurial repo, and now my `.env` doesn't show up in new worktrees. I have a `.worktreeinclude` file, so shouldn't Claude Code be copying it?**

Not once the hook is there. `.worktreeinclude` is the file that carries gitignored files such as `.env` into each new worktree, but Claude Code doesn't process it for `--worktree` when a `WorktreeCreate` hook is configured. The reason is that the hook takes the place of the default git behavior. Move the job into your hook script: have the script copy `.env` and any other local configuration files into the directory it creates.